**Poll, push and webhook: the three delivery modes of MCP Events**

Poll, push and webhook are the three ways the Model Context Protocol (MCP) Events extension delivers events, as defined in SEP-3415 (created 2026-10-05, Final). Offering three departs from MCP's usual stance of one way to do a thing. The proposal accepts a real cost for it: roughly three times the specification and SDK surface, two cursor placements (a cursor being the opaque resume position) and two subscription lifecycles. Its reason is that the deployment topologies events must reach are disjoint, so dropping any mode would strand a real population.